**Q: I assumed `platform.claude.com` is always needed when Claude Desktop on third-party (3P) uses the Claude API. Is that right?**

No. With the Claude API provider, the app contacts `platform.claude.com`, the browser sign-in page, only when neither a static key nor a credential helper is configured.

If your users do rely on browser sign-in, that one host isn't enough. The **Sign in with Claude Console** flow also needs `hcaptcha.com`, `*.hcaptcha.com`, and `challenges.cloudflare.com`, plus `api.workos.com`, `auth.workos.com`, and `sso.claude.com` when users sign in to Claude Console with single sign-on. The in-app **Egress** list, which computes an allowlist from your settings, can leave these hosts out, so allow them on the perimeter firewall even when the exported list doesn't show them.